**Why an MCP server may report a different Claude Code session ID than hooks**

A stdio MCP server launched by Claude Code can end up with a session ID that differs from the one in hooks and Bash. One cause is that the server keeps the ID from the moment it was spawned, while hooks and Bash get an updated ID on `/clear`. Another is resuming with `--continue` or a bare `--resume`, which may hand the server the initial startup ID. Passing the ID explicitly, as `--resume <session-id>`, gives the server the matching resumed value in `CLAUDE_CODE_SESSION_ID`.